**Q: Am I right that at Anthropic, Claude helps write the data documentation but people still own it?**

You're right. Anthropic's data team said in its June 2026 article on self-service analytics that poor or stale documentation is the common failure pattern across all four sources of truth its analytics agents consult: the semantic layer, lineage and the transformation graph, the query corpus, and business context. The team finds Claude exceptionally useful for closing that gap. Its examples are drafting column descriptions, proposing metric docs from query patterns and flagging undocumented models in CI. Curation and ownership, however, are managed by humans.